**Q: Suppose my watchlist says "EU regulators" but I only ever configured one feed. Will the claude-for-legal feed watcher tell me, and will it keep bugging me about it?**

It is instructed to tell you once. Step 0 of the `reg-feed-watcher` skill in the regulatory-legal plugin is a coverage check before pulling. Claude is told to compare your watchlist and feed configuration against `references/source-catalog.md`, the skill's catalog of sources. An obvious gap, such as having only `edpb.europa.eu` and missing ICO, CNIL and DPC Ireland, is flagged once at the top of the digest with an offer to suggest additions. The note points to `/regulatory-legal:cold-start-interview --redo` or a direct edit of `~/.claude/plugins/config/claude-for-legal/regulatory-legal/CLAUDE.md`. The skill says not to nag about the same gap repeatedly. If you explicitly skip a category, that choice is noted in CLAUDE.md so it sticks.